**Claude Platform telemetry destinations API: still need the beta header?**

No. OpenTelemetry export on Claude Platform came out of beta on December 16, 2026. Since that date, the telemetry destinations API, which concerns the destinations that receive your exported telemetry, doesn't require the `telemetry-destinations-2026-08-11` beta header. If your scripts were written during the beta and still send `telemetry-destinations-2026-08-11`, read Anthropic's "Migrate from the beta" guidance for OpenTelemetry export before you update them. New integrations can call the API without that header.